`skill_id` is the only path parameter of the Claude API's Delete Skill endpoint. It is a string that holds the unique identifier of the skill, and it fills the last segment of the request path:

```
DELETE /v1/skills/{skill_id}
```

An ID looks like `skill_01JAbcdefghijklmnopqrstuvw`, but that shape is not guaranteed, because the format and length of skill IDs may change over time.